**Q: Is there an example anywhere of Claude deciding which tool to call inside LlamaIndex? I'd like something that does more than one lookup.**

Yes. The Claude Cookbook has a Python notebook titled "ReAct agent", written by Ravi Theja and published on March 2, 2024. It builds LlamaIndex ReAct agents, with Claude as the LLM, for tool-based reasoning and action workflows. A ReAct agent alternates between reasoning about a task and calling tools until it can answer.

The notebook works through two kinds of tools. The first part uses simple calculator functions, `add` and `multiply`. The second part uses QueryEngine (RAG) tools, which answer questions from indexed documents, in this case the Uber and Lyft 2021 10-K SEC filings.